Suppose a misrouted message carried a seed company's germination-trial query to some other business, or a router along the way rewrote it or threw it away. The developer connecting Claude to the trial database wants a verdict on each case.

The relevant layer of an MCP tunnel in Claude Enterprise is the TLS session, which encrypts traffic from Anthropic to your proxy and covers no other hop. On that hop:

- **Reading or changing payloads:** prevented. Networks and systems between Anthropic and the proxy can't read or alter MCP payloads.
- **Delivery to another customer:** prevented. A routing fault can't send a request to another customer's proxy.
- **Dropped requests:** not prevented. A system between Anthropic and the proxy can drop traffic.

The hop from the member's app to Anthropic and the hop from the proxy to the MCP server are outside this protection.